**Q: We set up our MCP tunnel in claude.ai a while back, possibly during the research preview. How can I tell, and do the Claude Enterprise setup repair steps work for it?**

Look at the tunnel's page in claude.ai. It is a research preview tunnel if any of these is true:

* The page shows a **Beta** badge.
* The page shows **Beta token**.
* The page has no **Connect tokens** section.

For such a tunnel, the release decides what you can do. The Claude Enterprise repair instructions (running setup again, running it with a new token, revoking an unused certificate authority, and switching to one that setup added) apply only on release 3.0.0 or later. If you run an earlier release, follow the procedure for upgrading from research preview, or contact your Anthropic account team.